A button that says only **Apply HIPAA configuration**, on the **Organization settings > Data and privacy** page of a Claude Enterprise organization, shows that the unified HIPAA configuration isn't applied. Clicking it doesn't apply the unified configuration, which is the setting that lets an Owner turn on Claude Code cloud sessions, cloud scheduled tasks, and Remote Control. The organization should contact its Anthropic account team, or Anthropic Support (https://support.claude.com) if it has no account team. The same contacts can say whether the configuration is applied when the page shows none of the expected rows or buttons.